`/analyze-swap-curve`, a command in the LSEG Financial Analytics Plugin (anthropics/financial-services), computes three curve metrics in its final step. They are the 2s10s slope between the 2-year and 10-year points, the 5s30s slope between the 5-year and 30-year points, and the 2s5s10s butterfly across the 2-, 5- and 10-year points. The command then identifies opportunities of four kinds: steepener, flattener, butterfly or swap spread trades. The basis for these ideas is current levels versus historical norms.